Field service work passes through several workflows, beginning with initial diagnostics, moving to parts ordering and ending in final verification. IFS Nexus Black, the company behind the Claude-based assistant Resolve, developed agentic capabilities able to coordinate across them, with possible uses ranging from factory floors to disaster recovery. The team built these capabilities with the Agent SDK from Anthropic.